A university research office opens a new department, and Miguel's nightly script needs to make its name an allowed choice for labeling Claude projects. The script may submit the same name twice, and some department names were retired in earlier years.

The Claude API's beta organization endpoints handle this with Add Project Tag Value, which adds a value to the list of a project tag key, the label that projects carry a value for:

```
POST /v1/organizations/apps/project_tag_keys/{project_tag_key_id}/values
```

Repeats are harmless, since a value already on the list is returned unchanged. The retired names need attention: if the value is archived, it stays archived after the call. Miguel's script should therefore read `archived_at` in the response instead of assuming the value is active. Making an archived value active again is done in claude.ai's settings.